**Connecting an EU-region PagerDuty account**

PagerDuty accounts on the EU service region need one change when an admin connects them to Claude Tag. The PagerDuty connect form fills its **Allowed websites** field with `api.pagerduty.com` in advance, and that preset is not the value these accounts use. The admin should enter this host instead:

```text
api.eu.pagerduty.com
```

The other field, **Claude's API key**, still takes the API key from PagerDuty.